**I heard IG Group needed about a year to earn back what it spent on Claude. Correct?**

That's not what IG Group reported. Olga Pirog, who leads the company's Data and AI transformation team, said in Anthropic's case study that IG Group achieved full return on investment (ROI) within the first three months. She attributed the return to three sources: productivity improvements, speed-to-market gains and reductions in agency costs. Pirog also said that productivity increased by 100% in some use cases, a result she described as "beyond my wildest expectations." That doubling applied to some use cases, not to all of them.